A QA tester's hook script for a Claude Code plugin compares a text option to an expected word. One colleague wrote the value plainly, another wrapped it in double quotes, and the comparison fails for the second.

The plugin-settings skill in Anthropic's plugin-dev toolkit has a command for reading string fields that handles both. It works on `$FRONTMATTER`, the YAML settings block already extracted from the plugin's `.claude/plugin-name.local.md` file:

```bash
FRONTMATTER=$(sed -n '/^---$/,/^---$/{ /^---$/d; p; }' "$FILE")
VALUE=$(echo "$FRONTMATTER" | grep '^field_name:' | sed 's/field_name: *//' | sed 's/^"\(.*\)"$/\1/')
```

The `grep` keeps the line that starts with `field_name:`. The first `sed` removes the key and the spaces after it. The last `sed` strips surrounding double quotes, so a quoted value and an unquoted one give the same result. The tester replaces `field_name` in both places with her option's key.